Three days before a campaign launch, most of a marketing agency's content team saw Claude stop responding to new work at the same moment. One strategist, who also belongs to the research team, kept working without trouble.

The content team's pooled group budget in Claude Enterprise, the single monthly amount shared by the group, had run out. When that happens, usage pauses for group members who have no other pooled budget left. The strategist could still draw on the research group's pool. The others stay paused until an admin raises the pool or it resets the next month.

The agency had warning available: billing admins get email alerts at 50%, 75%, 95%, and 100% of the pool. To restore access before the launch, an admin opens the group's menu under Organization settings > Usage > Spend limits > By group/tier, selects "Edit limit," and raises the Monthly pooled budget.